**Q: I'm new to the claude-for-manufacturing plugin. How can I tell from a pulse day record whether that day's inputs were all there?**

Check `data_complete` first. On a pulse day record, the daily row written by the `morning-plant-pulse` skill, this boolean is true only when three exports each cover the whole production day: planning, production output and downtime.

Then read `gaps`, a list of strings that names every input that was missing, stale or partial. The list is empty only when `data_complete` is true.

A third required field in the same group, `backfilled`, tells you who wrote the row. It is true when the record came from the first run's back-fill rather than from the run for that day.